**`fallback_credit_token` as a prefill authorization**

`fallback_credit_token`, the code from a refusal's `stop_details` in the beta Claude Messages API, has a second effect beyond billing. When it is redeemed in the appended-assistant form, meaning the retry ends with one added `assistant` message holding the partial output, on a model that otherwise disallows assistant-turn prefill, the token also authorizes that one prefill. Prefill is the practice of ending `messages` with an `assistant` turn so that the response continues from it.